**Why a Claude Desktop chat may not read one of its project's folders**

A chat in Claude Desktop can be unable to read a folder that belongs to its project when that folder sits outside every folder the administrator has listed in managed configuration. This limit came with v2.19675.1 (2026-10-05), which restricted a chat's reading of project folders to those inside a listed folder. It applies when the list is set, and the key that holds the list is `allowedWorkspaceFolders`.